`"@name"` is how a Claude Approvals policy file (`.claude/approvals.yml`) refers to a value defined under its top-level `locals` key. The reference works in three positions:

* **Whole value**: of `paths`, a people list, `seats`, `verdict`, or `override`.
* **One list item**: of `paths`, a people list, or `seats`.
* **Inside a condition**: with no quotes of its own around the name.

The condition below compares the number of changed files with a local called `many`:

```yaml
"pr/files_changed > @many"
```